**What happens to open streams when a Claude apps gateway replica stops**

A rolling restart or scale-in does not cut off running requests right away on Claude apps gateway v2.1.274 or later. On receiving `SIGTERM` from the orchestrator, the replica takes no new connections while the requests and streams it is already serving get time to complete. That period, 25 seconds unless changed, is called the drain window. Work that outlasts it gets closed by the gateway, and a log search for this warning text shows when that occurred:

```text
drain window over after
```